Running a law school clinic means setting up the professor, ramping students up for the semester and handing matters off when the semester ends. Claude for Legal, Anthropic's repository of legal plugins, covers those steps in one plugin, which adds memo scaffolds, client letters (routine and plain-language), malpractice-aware deadline tracking and structured intake that spots issues across practice areas. Its per-practice-area supervisor guide has a pedagogy posture: assist, guide or teach. The README says ABA Formal Op. 512 is the frame it was built within. That plugin is `legal-clinic`.